Changing who can text a Claude Code assistant over iMessage normally requires no restart. The reason is that the iMessage channel plugin's server re-reads its configuration on every inbound message, picking up whatever the `/imessage:access` commands last wrote. To get the opposite, a configuration fixed at the state found on disk at boot, set `IMESSAGE_ACCESS_MODE=static`. In both cases the state lives in a single place, `~/.claude/channels/imessage/access.json`.